A QA automation product has Claude click through desktop applications to test them. It runs on both the Claude API and Amazon Bedrock. After a move to Claude Opus 5.5, the Bedrock runs pass while the Claude API runs stop with a 400 error, although the tool configuration is identical.

The difference lies in which computer use version each platform accepts for Claude Opus 5.5 (`claude-opus-5-5`):

| Platform | `computer_20251124` |
| --- | --- |
| Claude API | 400 error |
| Claude Models on Google Cloud (Google managed) | 400 error |
| Amazon Bedrock | keeps working |

On the Claude API and on Claude Models on Google Cloud (Google managed), computer use with this model requires the `computer_toolset_20260801` toolset. The QA team should replace the earlier `computer_20251124` tool with that toolset in its Claude API requests. The Bedrock deployment can stay on `computer_20251124`.